`CLAUDE_CODE_OPUS_4_6_FAST_MODE_OVERRIDE` was removed in Claude Code 2.1.160, and the environment variable is now a no-op, so setting it has no effect. The same version improved background-session teardown, which covers `claude rm`, `stop` and idle reap. Teardown now sends SIGTERM to running shell subprocesses before SIGKILL, so that their cleanup handlers run.